"I deleted the conversation, so why is the shift calculator still around?" The question comes from a developer at a brewery that uses Claude Enterprise. Claude had built the calculator as a code artifact in a chat, and a supervisor had made a second one by sharing content from that chat.

Deleting a chat removes neither of them. Code artifacts that Claude created in the chat survive it, and so do code artifacts that a user created by sharing content from it. The Compliance API has a separate endpoint for them, Delete code artifact.

The brewery's cleanup therefore has two parts. Delete chat removes the conversation, its messages and the files attached to those messages:

```bash
curl --fail-with-body -sS -X DELETE \
  "https://api.anthropic.com/v1/compliance/apps/chats/claude_chat_01H5CWunD7RpVJ5bHa8RCkja" \
  -H "x-api-key: $ANTHROPIC_COMPLIANCE_ACCESS_KEY" \
  -H "anthropic-version: 2026-10-21"
```

Delete code artifact is then called for both calculators. The chat delete is permanent and needs `delete:compliance_user_data`.